**Q: Same Claude Opus 5.6 medication prompt in staging and production, yet staging never states a child's dose and production does, a bit slower. Staging has no search. Bug?**

That difference is by design. Anthropic's medication dosing block, the `<medical_guidance>` system prompt text for apps that may get dose questions, has Claude act according to whether web search is available, such as through the web search tool.

With search, as in your production setup, Claude Opus 5.6 checks the product's label before it answers. That step adds latency and search costs. With no search, as in staging, the block has Claude withhold the dose and point the person to the label's dosing chart, a pharmacist or the child's doctor.